`/wrap-up`, the companion skill in Anthropic's launch-your-agent repository, runs a celebratory close for an agent built on Claude Managed Agents. It congratulates the founder, reopens the overview page, shows a primitives recap table that includes live IDs along with the run log, and offers 1–2 tailored extensions. Its hygiene sweep fixes issues silently and surfaces only what the founder must act on. No cost notes appear unless the founder asks. The dashboard and recap show the full model slug, for example `claude-opus-5-5`, never just "Opus-class".